Elena, a contractor, has received generated starter projects before that broke on first use, and she wants to know whether anything is checked before an assistant declares the job done. The `/new-sdk-app` command, from the agent-sdk-dev plugin in Anthropic's claude-plugins-official repository, tells Claude: "DO NOT consider the setup complete until the code verifies successfully".

What verification means depends on the language of the Claude Agent SDK project. For TypeScript, Claude checks for type errors with:

```bash
npx tsc --noEmit
```

It must fix all type errors, ensure that imports and types are correct, and proceed only when type checking passes with no errors. For Python, Claude verifies that imports are correct and checks for basic syntax errors. Elena should expect full type checking with TypeScript and an import and syntax check with Python.